# Questions and Answers: Strict `iss`, Lenient `resource` in MCP

Two parameters in Model Context Protocol (MCP) authorization for HTTP-based transports (specification version 2026-07-28) are handled under different rules. `resource` carries the canonical URI of the MCP server for which a token is requested. `iss` appears in the authorization response and names the issuer, and the client compares it with the issuer it recorded earlier from validated metadata.

**Is an uppercase host acceptable in an MCP server's URI?**
The canonical form is written with lowercase scheme and host components. Implementations SHOULD nevertheless accept uppercase ones for robustness and interoperability.

**Does that tolerance extend to `iss`?**
No. Once the value is decoded from the `application/x-www-form-urlencoded` response, the client MUST NOT fold the case of the scheme or host before comparing. Default-port elision, trailing-slash normalization, and percent-encoding normalization (RFC 3986 Sections 6.2.2-6.2.3) are forbidden as well.

**What does that mean in practice?**
Suppose the recorded issuer is `https://auth.example.com`. Each of these decoded values is a mismatch:

```
https://AUTH.example.com
https://auth.example.com/
https://auth.example.com:443
```

**Can one URL-cleaning helper serve both parameters?**
A helper that lowercases hosts or strips slashes cannot be run on `iss` before the comparison, whatever it does for `resource`.

**Is it worth building `iss` handling while inclusion is only a SHOULD for authorization servers?**
Client validation is already a MUST, and a present `iss` is always compared. A future revision of the specification is also expected to make inclusion a MUST for authorization servers, so implementers are encouraged to emit and validate `iss` now. Until that revision defines the upgrade path, whether a client rejects a response lacking `iss` continues to depend on the metadata field `authorization_response_iss_parameter_supported`.